Priya runs product at a small agency and has a client who wants live video inside an iPhone app, but the client cannot say what kind of experience they are after. She wants a short menu of proven shapes to put in front of them.

The partner-built Zoom plugin in Anthropic's knowledge-work-plugins GitHub repository has one. Its video-sdk skill includes a page called iOS High-Level Scenarios, which lists five use cases for Zoom Video SDK apps on iOS:

1. Concierge mobile sessions
2. Premium creator rooms
3. Mobile field diagnostics
4. iOS-first support escalation
5. Training cohorts

Each entry names the features that define it, so Priya can ask which one resembles the client's idea. The page sits at `partner-built/zoom-plugin/skills/video-sdk/ios/scenarios/high-level-scenarios.md`.